`data_retention_exemption.status` on a Claude API user profile comes with no explanation when it isn't `active`. A platform whose customer (end customer) applied to Anthropic for zero data retention (ZDR) works through four checks in order:

1. Ask whether the application is in review, declined, or still approved.
2. Ask whether the end customer linked the profile to the organization that Anthropic approved.
3. Confirm that the platform meets every prerequisite, accepted the Platform Zero Data Retention terms, and set `access_type` to `application`.
4. If the end customer is approved and the status still isn't `active`, ask the account team to have Anthropic check the profile.